A product manager named Tomás is writing a proposal for an internal tool. His draft describes a fixed script: open this file, run that command, change line 40. His engineer replies that the tool should decide those steps itself, and Tomás asks what such a thing is called and what it would be built with.

In the terms of the Claude Agent SDK, that tool is an agent. An agent is an application that finishes a task by planning its own steps and by calling tools, and those tools read files, run commands, or edit code. Tomás's script has its steps chosen in advance by a person, whereas an agent is handed the task and works out the steps. His engineer can build one with the Agent SDK, which is programmable in Python and TypeScript.